**Sizing a 10-page brochure in tokens**

For ten pages, a typical text estimate runs from 15,000 to 30,000 tokens, using the usual 1,500–3,000 per page; how densely the pages are filled determines the actual figure. Claude also receives a picture of each page, so add up to 15,680 visual tokens (10 × 1,568). The text range is only typical, but the image number is a maximum, and it does not vary by model. The Claude API keeps PDF page images inside the Standard resolution tier's limits, which is where the 1,568 cap comes from.